Before writing any application code, Mei wants a quick look from her terminal at how her recipe-planning agent's saved notes have changed. She has an Anthropic API key in an environment variable and the ID of the store that holds the notes.

A single curl call to the Claude API's beta List Memory Versions endpoint does the job. It returns the version history of a memory store, where each version records a memory being created, modified or deleted:

```bash
curl https://api.anthropic.com/v1/memory_stores/$MEMORY_STORE_ID/memory_versions \
    -H 'anthropic-version: 2026-10-21' \
    -H 'anthropic-beta: agent-memory-2026-07-22' \
    -H "Authorization: Bearer $ANTHROPIC_API_KEY"
```

Mei sets `MEMORY_STORE_ID` to her `memstore_...` value. The key in `ANTHROPIC_API_KEY` travels as a bearer token in the `Authorization` header. That header uses double quotes so that the shell expands the variable.